# How to stream with server-side fallback in the Python SDK

Server-side fallback, a beta feature, lets the Claude API retry a refused request on a different model inside one call. These steps stream such a response in Python and report which model answered.

**1. Send the request.** Use `client.beta.messages.create`, pass `fallbacks="default"`, list `server-side-fallback-2026-07-01` in `betas`, and set `stream=True`.

**2. Record the starting model.** The `message_start` event carries it in `event.message.model`.

**3. Update the model at each handover.** A handover appears as a `content_block_start` event whose block type is `fallback`. The new model is in `block.to.model`.

**4. Print text and read the stop reason.** Text comes in `text_delta` deltas, and `message_delta` holds `stop_reason`.

```python
import anthropic

client = anthropic.Anthropic()

stream = client.beta.messages.create(
    model="claude-opus-5-6",
    max_tokens=1024,
    fallbacks="default",
    messages=[
        {"role": "user", "content": "How do I prevent buffer overflows in C?"},
    ],
    betas=["server-side-fallback-2026-07-01"],
    stream=True,
)

model = None
for event in stream:
    match event.type:
        case "message_start":
            model = event.message.model
        case "content_block_start":
            block = event.content_block
            if block.type == "fallback":
                model = block.to.model
        case "content_block_delta":
            delta = event.delta
            if delta.type == "text_delta":
                print(delta.text, end="", flush=True)
        case "message_delta":
            print(f"\n{model} {event.delta.stop_reason}")
```

The last line printed pairs the tracked model with the stop reason. Printing each delta immediately works across a handover: the fallback model picks up from the text that has already streamed, so the earlier output stays where it is.